Argo CD and `kubectl apply` (Kustomize included) fall back on the Helm instructions for maintaining a Claude Enterprise MCP tunnel install whenever a step has nothing specific to the tool. Those Helm commands are written with `values.yaml` and the name `mcp-tunnel`, except where a step states something different. An install with another install name puts that name in place of `mcp-tunnel`. Every `kubectl apply` install uses its own server certificate and skips the automatic renewal check.